**How long until customers can link?**

There is no waiting period after publishing if Anthropic invoices your organization for its Claude API usage. Your Linked billing app, built on the Claude Platform OAuth beta, is open to any eligible customer as soon as you publish, because Anthropic performs no review of it. Finish your work with test users first, since publishing takes effect at once. This exemption from review is tied to invoiced billing, the arrangement in which an organization buys no prepaid credits.